**Does the one-credential limit in the Anthropic Java SDK v3 apply to the async client too? I figured only the sync builder checks.**

It applies to all three builders: `AnthropicOkHttpClient`, `AnthropicOkHttpClientAsync` and `AnthropicBackend`. On any of them you may set at most one of `apiKey`, `authToken` and `configurationProvider`. With two set, `build()` throws an `IllegalStateException` that names the pair; v2 sent both the key and the token. A `null` or an empty `Optional` isn't counted as set.

```java
// v2 sent both; v3 throws IllegalStateException
AnthropicOkHttpClient.builder().apiKey(apiKey).authToken(authToken).build();

// Fix: set one
AnthropicOkHttpClient.builder().apiKey(apiKey).build();
```

Pick the credential you want requests to use and remove the other call.